Route setters at a climbing gym photograph each new wall, and the gym's developer wants to see what Claude can say about such a picture before writing any integration. Claude's vision capability can be reached in three ways, and two of them need no code.

In claude.ai, the developer uploads the wall photo the same way as any file, or drags it and drops it straight into the chat window. In the Playground, part of the Claude Console at https://platform.claude.com/playground, the photo is added directly to any **User** message block. The third way is an API request, where the picture is supplied as an `image` content block, and this is the route that the gym's member app would call once the experiment looks promising.